`#if defined(WIN32)` is the preprocessor wrapper that WIN32-only listener methods need in the Zoom Windows Meeting SDK. The Windows Meeting SDK guide in the partner-built Zoom plugin says that when such a method, for example `onNotificationServiceStatus`, fails to compile, the cause is that this wrapper was forgotten. Its fix is to enclose the method between `#if defined(WIN32)` and `#endif` in both the .h file and the .cpp file. The wrapper looks like this, with the parameter list abbreviated:

```cpp
#if defined(WIN32)
void onNotificationServiceStatus(...) override;
#endif
```